Before a Java application sends a message to the Claude API, it gathers the token maximum, the user's text and the model choice into one parameters object. The Anthropic SDK for Java assembles that object through a chain of calls ending in `.build()`:

```java
MessageCreateParams params = MessageCreateParams.builder()
    .maxTokens(1024L)
    .addUserMessage("Hello, Claude")
    .model(Model.CLAUDE_OPUS_5_6)
    .build();
```

The chain is the `MessageCreateParams` builder, and the example writes the token value as the long literal `1024L`.